Changing only the agent's model leaves a Claude Managed Agents migration to Claude Fable 5.2 unfinished if that agent has an advisor. As the executor, meaning the model running the agent, Claude Fable 5.2 accepts just two advisors: Claude Fable 5.2 and Claude Mythos 5.2. The value to edit alongside the agent's model is therefore the advisor's own `model`, which should become either `claude-mythos-5-2` or `claude-fable-5-2`.